**Q: Brand name comes back empty from `get_info_from_identifiers` in the S&P Global funding-digest skill. What next?**

Follow the fallback order in the skill's Sector Seed Companies Reference, in anthropics/financial-services. First, call `get_info_from_identifiers` again with the company's S&P Global legal name, since some brands differ from their legal entity names. If the legal name also fails, the company may not be indexed yet. The last resort is to use the `company_id` directly as the identifier. Runway ML shows the sequence: if the brand name returns nothing, try "Runway AI, Inc.", and if that fails too, pass C_633706980.